Repairing token refresh logic in `auth.ts` until all tests pass, with a ceiling of 10 iterations, can be set up as one looping command in Claude Code. The prompt tells Claude to output `<promise>FIXED</promise>` once the tests pass, and the matching phrase is also given as an option:

```
/ralph-loop "Fix the token refresh logic in auth.ts. Output <promise>FIXED</promise> when all tests pass." --completion-promise "FIXED" --max-iterations 10
```

Within the current session, the user watches fix attempts, test runs, failures and further iterations on the solution. This invocation is the bug-fix example in the Ralph Loop plugin's help command.